Step 9 of the month-end-prep skill in Anthropic's Small Business plugin covers what happens after the close. Claude is told to state in one line what closed and what is still open, then to make at most three next-step offers, never repeating one the owner declined that session. "Cash forecast" runs `cash-flow-snapshot`, and "Build me a report" runs `report-builder`. "Taxes" runs `/tax-prep` when quarter or year end is near, and is offered only when the business context says Country is US, since that chain's tax math is US federal.